Indirect phrasing is one reason Claude might assign a support ticket the wrong intent, where intent means the category describing what the customer wants. Customers often describe a situation instead of asking a question. The message "I've been waiting for my package for over two weeks now" might be an indirect request for order status. To help a classifier such as one built on `claude-haiku-5-5`, supply it with some real customer examples of such requests and label each with the intent that lies underneath.